**Aren't `tunnel-setup` and the old connect token Secret the same cleanup item? My notes for our Helm-based Claude Enterprise MCP tunnel list them as one.**

Split them, because they have different timing and different conditions after a domain or ID fix. Any `tunnel-setup` Secret goes in step 1, which always runs and in which an Owner also revokes the setup tokens that you got for the correct tunnel. The old connect token Secret, whose name you recorded from `tunnel.connectTokenSecret`, waits until step 4 and is deleted only if you stored a new connect token in a new Secret. A repair that kept the original connect token therefore removes any `tunnel-setup` Secret and skips step 4. Neither step deletes the `mcp-tunnel` Secret, which you keep.